**`subagentStatusLine` effort and the memory `modified` timestamp**

`subagentStatusLine` received an addition to its payload in Claude Code 2.1.214 (July 18, 2026): reasoning effort was included, so that custom agent rows could render both the model and the effort. A second addition in the same version concerned memory files, whose frontmatter gained a `modified` timestamp written in ISO format.